On weekdays, a library consortium's Claude API agent sorts about twenty patron requests per session. After holidays, a backlog makes its sessions far longer. The developer wonders whether shrinking the agent's history pays off in both cases.

Anthropic's test on Claude Sonnet 5 (August 19, 2026, three runs per setting) found that run length decided it. With prompt caching and input trimming already on, it added one context lifecycle lever at a time. The prune, which rewrites search results over 2,000 characters, had no effect on a 20-issue triage job but cut cost 39% on the long variant. Compaction, triggered at a set input-token count, saved 7% on the short job, below the 10% threshold counted as no change, and 32% on the long one.

The developer should test the prune and compaction on holiday backlogs first and expect little on weekdays.